Reviewing a Claude API agent's calls one by one may reveal some that ordinary code could replace: reshaping data from one format to another, fetching a value by its key, computing a sum. None of these requires a model when the application can do the work itself. Each replaced call shortens the loop, which is the aim of the lever known as taking steps off the model.